The eval-audit-and-sweep skill tells Claude to confirm two things with the user before a parameter sweep: which models they can access and how many trials to average. All three model families (Haiku, Sonnet and Opus) are selected by default, and one is dropped only if the user lacks API access to it. Claude is not to ask the user to prune the grid. If the access check leaves a single model, Claude is to flag before launching that the sweep will rank parameter settings within that model but will not produce a cross-model comparison.